New hires chat with an onboarding assistant on Claude Opus 5.5 that carries a long employee handbook. The team stopped rewriting the opening instructions and now inserts department-specific rules later in the chat, expecting cheaper requests. Costs did not move.

The inserted rules are mid-conversation system messages, `role: "system"` entries appended to `messages` on the Messages API. Their benefit is leaving an already cached prefix untouched. They do not start caching, and appending one writes no cache entry. These requests contained no `cache_control` at all, so nothing was cached and no savings existed to protect.

Prompt caching turns on in either of two ways: the top-level automatic caching field, or an explicit breakpoint on a content block, such as the handbook's last block:

```json
{ "type": "text", "text": "...end of handbook...", "cache_control": { "type": "ephemeral" } }
```

The department rules then go after that breakpoint.